# Design note: a `WorktreeRemove` hook for Claude Desktop SSH hosts

**Context.** Our Linux SSH hosts have a `WorktreeCreate` hook that makes a working folder for each Claude Desktop remote session started with **Worktree** turned on. Some of those folders aren't under Git. The matching `WorktreeRemove` hook on the host can delete a folder, so its design decides whether unsaved work survives.

**When the hook is called.** In Claude Desktop 19.28495.1 or later, it runs when a user deletes a session that works in such a folder. A second trigger exists from Claude Desktop 19.39161.0 on installs that don't use the Enterprise Admin Console: for an archived session, the user clicks **Delete folder** and confirms.

**What Claude Desktop protects.** It holds the hook back when the folder is a Git worktree with uncommitted changes. A folder outside Git gets no such check, and nothing but the hook can protect unsaved work there.

**Decisions.**

1. The hook looks for unsaved work before deleting anything, and it stops with an error when it finds some.
2. We don't depend on the hook to clean up every folder, because automatic deletion doesn't run it.
3. Anyone who disables worktree creation must plan for cleanup. The two settings that turn off `WorktreeCreate` also turn off `WorktreeRemove`. They are `EnterWorktree` in `disabledBuiltinTools` in Claude Desktop's configuration, which covers every host, and `disableAllHooks` in one host's Claude Code managed settings.